# How to install the long-running primitives config for Claude Code

Anthropic's GitHub repository anthropics/cwc-long-running-agents has a directory named `claude-code-config`. It holds example implementations of the primitives, or building blocks, of a long-running agent harness, written as native Claude Code hooks. The `.claude/` folder inside it is a starting point. It is meant to be copied into a project, after which its file paths and matching rules are adapted to fit that project.

**Step 1: Check the prerequisites.** Three tools are required: `bash`, `git` and `python3`. Confirm python3 in particular. The hooks use it to parse JSON, and if it is missing they silently no-op, meaning that they do nothing and give no sign of it.

**Step 2: Copy the folder, set permissions and launch.** Run these commands from the `claude-code-config` directory:

```bash
cp -r .claude/ /path/to/your/project/
chmod +x /path/to/your/project/.claude/hooks/*.sh
cd /path/to/your/project && claude
```

The first line copies the config, the second makes the hook scripts executable, and the third starts Claude Code in the project.

**Step 3: Create a results file.** One of the hooks, `verify-gate.sh`, is called the verify gate. It guards a results file that you create in your own project. The default name is `test-results.json`, and `RESULTS_FILE` overrides that name. Any shape is acceptable for the contents, since the hook cares about two things only: that the file exists, and that the agent opened evidence before touching it.

**Step 4: Adapt.** Review the paths and matching rules in the copied files and change those that do not match your project.